**The carried-over text review: step two of migrating to Claude Fable 5.2**

The review of carried-over text follows the setting of `effort` in a migration to Claude Fable 5.2. Read everything you are bringing along: system prompts, skills, agent files, memory files, notes and harness text (the harness being the code that runs the agent). Remove or test whatever was designed for earlier models, such as standing instructions to delegate, instructions to think less, or hard style rules. Make these edits in new conversations only, since changing a stored conversation's system prompt can fail the prefix check with a 400 error.